A marketing coordinator has an idea for an internal assistant that would draw on two company systems that have never worked together. She assumes the linking alone would kill the project, and asks how staff at TELUS got past that.

Part of the answer is the Model Context Protocol (MCP). According to Anthropic's customer story, MCP enables Claude to connect previously incompatible business systems at TELUS, the Canadian communications technology company. That eliminates the complex integration work that would have made team-built AI solutions impossible. The story credits MCP with powering, in part, the grassroots building that produced more than 13,000 custom AI solutions. Justin Watts, Distinguished Engineer at TELUS, called MCP "the most transformative technology to impact TELUS in decades."